High is the middle of the effort scale in the Claude API Java SDK, with two levels under it and two over it. Below are `LOW` and `MEDIUM`; above are `XHIGH` and `MAX`. All five, `HIGH` included, are constants of `OutputConfig.Effort`, written in capitals and supplied while building an `OutputConfig`. Changing level means swapping a single constant:

```java
OutputConfig.builder().effort(OutputConfig.Effort.HIGH).build()
OutputConfig.builder().effort(OutputConfig.Effort.MAX).build()
```